A protocol writer has three options for sample wording in a clinical trial template: keep it unchanged, tailor it, or delete it when it does not suit the protocol. Tailoring means adapting the wording to the planned trial's design, its conduct and its study intervention, meaning the drug, biologic or device. These options apply to what `FDA-Clinical-Protocol-Template.md` calls example text, in the clinical-trial-protocol skill of Anthropic's anthropics/healthcare repository.